An IT administrator at an architecture practice gets a request from several project teams: they want Claude in their Slack channels. She would like one assistant that represents the whole firm, and she wants administrators to be the people who decide what access it has.

Claude Tag matches both wishes. This Slack integration runs `@Claude` in a team's channels as the organization's shared identity, so the project teams all address the same `@Claude`. Its access is admin-configured, which puts those settings in the hands of administrators like her. Day-to-day use stays open to the teams, since anyone in a channel can tag `@Claude` into a thread and hand it a task.

Before going further, she confirms that the practice is on a Team or Enterprise plan, the plans that offer Claude Tag, and then follows the Claude Tag documentation on claude.com to set it up.